To find out whether Claude captured a brand correctly, ask for a realistic piece of work and compare the result with the brand. "Make a one-pager about [a topic your team commonly presents on]" is one such request; "Design a dashboard showing [relevant metrics]" and "Create a landing page for [your product]" are two others. Running a prompt like these in a test project is how a generated design system is validated in standalone Claude Design at claude.ai/design.